Mei-Ling teaches a finance course and is scripting a demo in Python. She has a question, notes that smaller models pulled from several statements, and a wish for a chart, but she is unsure how to package all three in one request.

In the Claude Cookbook recipe "Using Haiku as a sub-agent" (published March 13, 2024), Claude Opus 5.5 receives a single user message with one text content block. That text holds the question, a request for matplotlib code, and the combined output of the Claude Haiku 5.5 sub-agents (the calls that read the PDFs) under the heading "Extracted Information:".

```python
messages = [
    {
        "role": "user",
        "content": [
            {
                "type": "text",
                "text": f"Based on the following extracted information from Apple's earnings releases, please provide a response to the question: {QUESTION}\n\nAlso, please generate Python code using the matplotlib library to accompany your response. Enclose the code within <code> tags.\n\nExtracted Information:\n{extracted_info}",
            }
        ],
    }
]
```

Mei-Ling passes this list to `client.messages.create` in the Anthropic Python SDK.